A custom skill in Claude Code is a reusable workflow saved as a `SKILL.md` file in a folder named after the skill:

```
.claude/skills/<name>/SKILL.md
```

The file creates a `/name` skill. One example is a `/ship` skill that runs tests and lint before committing. Skills are plain Markdown, so a colleague who sees the file posted with a one-line description can adopt it immediately. The Claude Code champion kit estimates approximately five minutes to share each skill.